An engineering manager wants low-risk changes to merge without waiting for a person, so she plans to set GitHub's required-approval count to 0 and let an automated check decide how many people must sign off. Her question is whether a developer could get around that on purpose.

With the pull request review crew (`pr-review-crew` in Anthropic's claude-quickstarts repository), the answer is yes, as long as GitHub Actions is the source of the required check `review-crew / people`. That check guards against honest mistakes only. Every workflow in the repository runs as the same GitHub Actions app, and anyone who can push a branch can add a workflow that sets the check. Once GitHub's own count is 0, someone who sets out to skip review can do so. If she needs to stop that, the quickstart's hard gate, `gate.yml`, moves the check to her own GitHub App.